**Attributing legacy cost report items to a workspace**

To see which workspace a Claude API cost came from, a request to the legacy cost report must group by workspace. Each cost item then carries an ID such as `"wrkspc_01AbCdEfGhJkLmNpQrStUvWx"`, except that costs of the default workspace show `null`. An ungrouped request also yields `null`, so the meaning of an empty value depends on whether workspace grouping was asked for in `group_by[]`. The field in question is `workspace_id`, part of the cost items returned by Get Cost Report (`GET /v1/organizations/cost_report`). New integrations should turn to `GET /v1/organizations/analytics/cost` instead.